A team running a Ruby tool that summarizes podcast transcripts already shows summaries live with `client.messages.stream`. Now they want to try a Claude API feature that is still in beta, and they wonder whether their display and logging code must be rewritten.

It can stay as it is. To stream with beta features in the Claude API Ruby SDK, call `client.beta.messages.stream` and pass the beta names in the `betas:` array. The beta method has the same helpers as the standard one: `stream.text` for text as it arrives, and `stream.accumulated_message` for the complete message at the end.

```ruby
stream = client.beta.messages.stream(
  model: :"claude-opus-5-6",
  max_tokens: 64000,
  messages: [{ role: "user", content: transcript }],
  betas: beta_names
)

stream.text.each { |text| print(text) }
message = stream.accumulated_message
```

In this example, `beta_names` is the team's own array of beta names and `transcript` is their input string.